**A coworker told me the Email Marketing for GoHighLevel plugin ships with seven skills. Is that correct, and what are they called?**

Your coworker has the number right. The MakeBox plugin Email Marketing for GoHighLevel, listed in the Claude marketplace, includes these seven skills: check-email-results, compare-email-campaigns, improve-email-subject, manage-email-templates, more-gohighlevel-tools, schedule-email-campaign and write-email-campaign. Six of them deal with email: reading results, comparing campaigns, sharpening subject lines, handling templates, scheduling or sending, and writing. The remaining one, more-gohighlevel-tools, reads or changes the parts of GoHighLevel that are not email campaigns.